**Why the same Managed Agents tool can run once and be denied later**

In a Claude Managed Agents session, one `bash` call might execute while a later `bash` call is refused or held for approval, with no configuration change in between. This happens when the decision is made per call, using what the call was given as input and what the session contains so far. Running, denial and pausing are the only possible results, and each call gets just one of them. The permission policy that behaves this way is `auto`.